**Postmortem of a hypothetical mismatch: equal timestamps, unequal sums**

*Scenario.* A TypeScript script pulls a multi-page report by project tag from the Usage and Cost Analytics API (beta, header `analytics-usage-cost-2026-08-24`). It then fetches the total by repeating the request with the group-by values left out. The summed rows miss the total by more than the last few decimal places, so rounding can't explain the gap.

*Investigation.* The engineer works through four checks in their intended order.

First, she confirms that the sum includes rows with no project or no tag value. It does.

Second, she compares the `data_refreshed_at` timestamp, which each response carries beside `data`:

```typescript
if (report.data_refreshed_at !== total.data_refreshed_at) {
  console.log("Data was refreshed between the requests. Send both again.");
}
```

Here `report` and `total` are the two parsed JSON responses. The values match. Had they differed, the data would have been refreshed between the calls, and the fix would have been to resend both.

Third, she verifies that the script read every page. It did.

Fourth, she resends both requests, because results can change between pages. In this scenario the new sum agrees with the new total.

*The mistaken assumption.* The script had compared the timestamp on each page with the one on page one and treated a match as proof that nothing changed. That check always passes, since every page of a report repeats the first page's timestamp.

*Change made.* The per-page comparison was removed, and a remaining mismatch now triggers a resend of both requests. Ports to Java or PHP read `dataRefreshedAt`, while C# and Go read `DataRefreshedAt` beside `Data`.